Claude Models on Google Cloud (Google managed) and Microsoft Foundry (hosted on Anthropic) share one model list for keep-tail compaction, the Messages API beta that summarizes older turns and keeps recent turns verbatim. Both support Claude Fable 5.2, 5.1 and 5; Claude Mythos 5.2, 5.1 and 5; Claude Opus 5.6, 5.5, 5, 4.8, 4.7 and 4.6; Claude Sonnet 5.6, 5.5, 5 and 4.6; and Claude Haiku 5.5.